Leila maintains a code-review script and wants Claude to look at files without ever running shell commands. She left Bash out of her list of approved tools and was surprised to find that the tool had not gone away.

That is how the Claude Agent SDK for Python works. By default, Claude has access to the full Claude Code toolset, which includes Read, Write, Edit, Bash and others. The `allowed_tools` option is a permission allowlist that auto-approves the tools it names, and it does not remove anything from that toolset. A tool left off the list falls through to `permission_mode` and `can_use_tool` for a decision.

To block a specific tool, the option to use is `disallowed_tools`. Leila blocks Bash there, and she keeps `allowed_tools` for tools such as Read that she wants approved automatically.